Test traffic that produces no new objects tells you that former workspaces have stopped writing to your Google Cloud bucket. After every workspace is off the customer-owned bucket in the Enterprise Frontier Safeguards (EFS) beta, send requests from each of them, keeping sensitive data out. Skip the **Draining** status as evidence, since it can show early. Watch the bucket's `slab/` path until nothing new lands, with `gcloud storage ls` and the `--recursive --long` flags. Substitute your `bucket_name` and `organization_id` in this example:

```bash
gcloud storage ls gs://acme-claude-retention/8a3f2c1e-5b7d-4e9a-a1c6-2f4e8d0b7c35/safeguards-data/slab/ --recursive --long
```